**Two layers of error handling for a single-shot Agent SDK query**

Checking result messages alone leaves gaps in a Claude Agent SDK script. If the Claude Code process can't be started or reached, no result message ever arrives. If an error result does arrive, an exception follows it. So a single-shot `query()` needs try/except in Python (try/catch in TypeScript) as well as a test for subtypes such as `error_during_execution`:

```python
try:
    async for message in query(prompt="Process data", options=options):
        if (
            isinstance(message, ResultMessage)
            and message.subtype == "error_during_execution"
        ):
            print("Execution failed")
except Exception as error:
    print(f"Session ended with an error: {error}")
```

The snippet runs inside an async function, with `options` a `ClaudeAgentOptions` object.